Tooling that has saved an ID such as `apr_01Tk7mWb4XcQ9dF2yLs8Vn3e` can keep using it after the rule's coverage changes. A host rule in a Claude Tag Bundle can be edited in place: send `methods` alone, for example, and its `hosts` and `ports` remain as they were. Each list that's included does replace its stored counterpart. This in-place edit is the update operation for domain entries, the rules allowing or blocking Claude's network requests, in the beta Claude Tag API for Claude Enterprise organizations.